SEP-2322, titled Multi Round-Trip Requests, is a Standards Track proposal for the Model Context Protocol (MCP), created on 2026-02-03. It described two ways that servers at the time could match an elicitation response (the client's answer to a server's request for more information) arriving at one server instance with a tool call still running on another. One was a persistent storage layer shared across instances, and the other was statefulness in load balancing. The proposal has Final status and is kept as a historical record, so the current MCP specification is authoritative.